Architecture Design is Phase 4 of the `/feature-dev` workflow in Anthropic's Feature Development Plugin, and its goal is to design multiple implementation approaches. It launches 2-3 `code-architect` agents, the plugin's specialized design agents, each with a different focus:

- **Minimal changes**: smallest change, maximum reuse
- **Clean architecture**: maintainability, elegant abstractions
- **Pragmatic balance**: speed plus quality